Before approving a search upgrade for his publishing company's archive, Marcus, a finance lead, asks for a rough cost. He suspects that sending a whole document to Claude once per chunk would be too expensive.

The upgrade is Contextual Embeddings, in which Claude generates a short context for each chunk before it is embedded. The Claude Cookbook contextual retrieval guide, published September 13, 2024, gave a worked example using prompt caching. For 800-token chunks in 8k-token documents, with 100 tokens of generated context, the total cost was $1.02 per million document tokens.

The savings come from writing each full document to the cache with its first chunk and reading it back at a discount for the remaining chunks. The cost is paid once, at ingestion. Marcus should treat $1.02 as a dated example tied to those sizes, since cache read prices differ by model.